Out of habit, Lucía copies the same health URL into both probe blocks of every Deployment she writes: once for "is it alive" and once for "can it take traffic." She is about to do this for the pod that her team's Claude Code runners connect through.

For the Claude Code self-hosted Agent Proxy, the `/readyz` endpoint belongs in the readiness probe and not in a liveness probe. The example Deployment calls it with `httpGet` on port 8081, the health listener's port, and allows 5 seconds:

```yaml
readinessProbe:
  httpGet:
    path: /readyz
    port: 8081
  timeoutSeconds: 5
```

The probe can reach that port when `SELF_HOSTED_AGENT_PROXY_HEALTH_ADDR` is set to `:8081`. With `/readyz` as the readiness probe, Lucía sets the Service's `publishNotReadyAddresses` field to `true` for a single replica and omits it for several replicas.